**Two phrases for keeping work out of threads**

"Tell me what's wrong in these repositories and don't fix anything yet" is something you can say in a Claude Code project conversation to go through the findings before any of them becomes a thread, a session Claude starts for a task. "Answer that here instead of starting a thread" serves a different case: it corrects Claude after it starts a thread for something you meant as a quick question. Projects are in public beta on Pro, Max, Ultra, Team, and Enterprise plans.